A birdwatching app's species-identification chat is pausing for the winter. Its developer, who uses Claude Models on Google Cloud (Anthropic managed), plans to park the workspace on an older retention option and flip it back in spring.

That plan needs an adjustment. The workspace is on Enterprise Frontier Safeguards (EFS, in beta) and keeps its Sealed Safety Data in customer-owned storage, a bucket in the developer's own cloud account. Selecting the **Legacy ZDR** card (Legacy Zero Data Retention) on the workspace's **Data retention** page in the Claude Console, where that card is listed, takes the workspace off EFS.

On Claude Models on Google Cloud (Anthropic managed), the route back to EFS after **Legacy ZDR** is a new workspace, created on the **Enterprise Frontier Safeguards** card. The spring relaunch should therefore include time to create that workspace and to point the app at it.